Does Anthropic itself say anything about pricing for Claude on Amazon Bedrock, or does that information come only from AWS? Anthropic does provide pricing details. Someone who uses Bedrock's `bedrock-runtime` endpoint (the `InvokeModel` and `Converse` APIs) and has already read AWS's Amazon Bedrock pricing page and its Bedrock pricing guide has a third reference available. It is in Anthropic's Claude Platform documentation, and the heading to look for is "Cloud platform pricing".